**Q: Is one combined preserved-thinking report for the whole product enough, or should I split it?**

Split it by traffic class. Preserved thinking on Claude API models such as Claude Fable 5.2 invalidates `thinking` blocks when the system prompt, tools or earlier messages change, and those edits come from the harness, the code that assembles requests. An interactive chat path and a background agent loop are different harnesses even when they use the same API key.

Identify the distinct classes while scoping. Then build a break profile (which conversations break and why), apply fixes and run every validation separately for each class.